To represent the status of a recording, a live stream, the network or a device, the Zoom Video SDK for Flutter has status enums, according to the partner-built Zoom plugin in the anthropics/knowledge-work-plugins repository. For things that go wrong, it has error enums and failure reasons, and for session measurements it has session quality/statistics objects. The plugin's Flutter module map collects these under the heading "Models / enums", apart from its core modules and its media and session helpers.